`%USERPROFILE%\.local\bin\claude.exe` is the file to look for when Claude Code stops launching right after an update on Windows, with either `'claude' is not recognized` or `Couldn't start C:\Users\you\.local\bin\claude.exe`. Three outcomes are possible:

* The file is present and the message says "not recognized": verify your PATH.
* The file is present and the message says "Couldn't start": apply the fix given in that message.
* The file is gone: restore it from its backup.